Consider an app that prompts a user whenever a Claude Managed Agents agent needs something from them: approval of a tool call, the result of a custom tool, or a new message. One webhook type reports all three waits and also reports a pause at the session budget. That type is `session.status_idled`, handled here with the Python SDK's beta client:

```python
event = client.beta.webhooks.unwrap(raw_body, headers=headers)
if event.data.type == "session.status_idled":
    session = client.beta.sessions.retrieve(event.data.session_id)
    notify_user(session)  # your own function
```

`raw_body` and `headers` are the untouched request body and headers. With async tools, a call that is waiting on you might not produce this webhook.